Consistent copy depends on settling small questions once: "five features" or "5 features" (spelling out 1-9 with numerals for 10+, or always numerals), "50%" or "50 percent", "3:00 PM" or "15:00", and "we're" or "we are". Other decisions cover the Oxford comma, sentence or title case for headings, spaces around em dashes, how dates are written, and whether list fragments end in periods. Anthropic's Marketing plugin gathers these nine options under grammar and mechanics in its brand-review skill, which says to document them and enforce them consistently.